**A coworker already set up some MCP config on our self-hosted Claude Managed Agents server. To allow my host, do I paste a second `mcp:` block at the bottom of the settings file?**

No, edit the block that's already there. When the settings file has an `mcp` section, new Model Context Protocol (MCP) hostnames belong inside it, under `allowed_hostnames`, which is the list of hosts that the server is permitted to connect to. If your coworker allowed `mcp.example.com` and you need `tools.example.com`, the result looks like this:

```yaml
mcp:
  allowed_hostnames:
    - mcp.example.com
    - tools.example.com
```

Use the exact hostname, since an entry doesn't cover subdomains. Apply the change afterward, and only then add the MCP server's URL to your agent.